**Anthropic Terraform provider: release timeline, December 2026**

The Anthropic Terraform provider, installed from `anthropics/anthropic`, is public beta software that manages an Anthropic organization and its Claude Managed Agents resources as code. Versions 0.2.0 through 0.5.0 came out within one week.

**2026-12-15, version 0.2.0.** A breaking change turned settings that had been strings into objects. `effort = "high"` became `effort = { high = {} }`, and `permission_policy = "always_ask"` became `permission_policy = { always_ask = {} }`. The name inside the braces is the old value in lower case. A configuration written for 0.1.0 makes `validate` and `plan` say "object required, but have string" until it is edited.

**2026-12-16, version 0.3.0.** Beta telemetry destinations lost their deprecated fields, also a breaking change. The beta resource stopped sending a beta value by default and now has the same fields as the generally available API. `last_error`, `last_error_at` and `last_success_at` moved from directly under `delivery_health` to `delivery_health.traces`, and the API's response to a delete has `telemetry_destination_id` where it used to have `id`.

**2026-12-18, version 0.4.0.** A Workspace's `safeguards_storage` gained the value `none`, for zero data retention. Workspaces and telemetry destinations became manageable on Google Cloud: `anthropic_workspace`, `anthropic_beta_workspace`, `anthropic_telemetry_destination`, `anthropic_beta_telemetry_destination` and their data sources work with `platform = "google_cloud"`.

**2026-12-21, version 0.5.0.** The endpoint that deletes Admin API keys was removed.